**`ce-plugins-2026-09-01` beta header**

`ce-plugins-2026-09-01` was the beta header sent by the beta plugins methods and commands. Version 2.21.0 of the Anthropic Python SDK (2026-12-14) stopped sending it, because the API no longer needed it, and added support for plugins and plugin marketplaces outside beta. In the same release, the beta method and the CLI command that write a plugin's installation setting were renamed from `set` to `update`, which is their name outside beta.